Only one kind of question from CAIS's assistant, CAISey, gets a reply from Claude during a read: the question about which household is meant. When CAISey closes an answer by offering more detail or proposing another search, Claude does not respond to it. The Claude for Financial Advisors plugin from Anthropic states this limit among its rules for reading a CAISey answer.